**When the plumbing gets blamed on the model**

A food-truck ordering bot on the Claude API looks slower and less accurate after lunch-hour test runs. Digging in, the developer finds that response times include waits between retries, and that the accuracy column includes zeros from a menu-lookup tool that was broken.

The name for this is **conflation**, the central failure mode of an eval harness, the code around the model call. It happens whenever a non-model artifact lands in the same column as a genuine model result. Typical artifacts are an infrastructure error, a truncated response, a broken tool and a retry delay. The eval then attributes to the model something that belongs to the plumbing.

To separate them, send attempts with no scorable output to `errors.jsonl`, mark responses clipped at `max_tokens` with `status: truncated`, and record each row's attempt count so retries can be excluded from latency.